**We rate-limit per tenant using MCP request headers at our proxy. Those headers are always trustworthy, right?**

Only when the protocol version in use makes the server check them against the body. In the Model Context Protocol (MCP) Streamable HTTP transport, revision 2026-07-28, an intermediary that enforces policy on mirrored headers (headers that copy values from the JSON-RPC body), for example routing or rate-limiting by tenant, SHOULD verify that the `MCP-Protocol-Version` header indicates a version requiring header–body validation.

When the version is older, or when `MCP-Protocol-Version` is absent, your proxy SHOULD reject the request instead of trusting header values that nothing has validated. Otherwise the proxy could apply policy for what the header claims while the server acts on a different value in the body.